Among the Launch stage failure modes in Anthropic's "The Founder's Playbook: Building an AI-Native Startup" is expansion before the company is ready. The guide warns that moving too early into a meaningfully different market introduces new user behaviors, compliance requirements, payment infrastructure and baseline expectations that the product wasn't designed around. The company can end up with too many new variables to interpret its own data clearly, and it risks neglecting its original user base while chasing an unproven audience.